A systems administrator has just been handed API access at a company that uses Claude, and she wants her first script to pull a record of what has been happening across the account. She is not yet interested in individual chats or projects, only in the overall stream of activity.

Anthropic's Compliance API has one endpoint for this, named "Query compliance activities":

```
GET /v1/compliance/activities
```

It lists compliance activities for the authenticated tenant, meaning the tenant that the request is authenticated as. The path contains no organization ID or other placeholder, so her script calls it exactly as written. Since the method is `GET`, the call reads activity records. Other Compliance API paths, such as `/v1/compliance/organizations` and `/v1/compliance/apps/chats`, cover organizations and chats when she needs them later.